It is common for a small business to have no benefits program, so boilerplate left in an offer letter could promise something the owner never agreed to. The fix is to remove all the benefits wording whenever the employer has not named a program. Otherwise the letter lists 3–5 key benefits, such as medical/dental/vision insurance or paid parental leave. This rule governs the Benefits section in the offer letter template of the job-post-builder skill, part of Anthropic's Small Business plugin.